Picture a screenshot taken just as a page's title changes: the executor returns the image and a `browser_state` tab report, and Claude hears nothing about the change. The Claude API's browser use tool (`browser_toolset_20260801`) renders and remembers nothing from such a result. Tab context shows up later, once a result combines text with `browser_state`. Only a reported download event alters this, because the API's download lines supply the text that the `Tab Context` footer follows. In every other such case, the fix is a short `text` block next to the image.